Access, more than speed and scale, was the deeper change one Zapier engineer reported from her AI tooling. She could now work with layered data in new ways, put together clear visual reports within minutes without depending on another person, and back up an argument with evidence. The engineer was Larisa Cavallaro, Zapier's AI Automation Engineer, and she credited Anthropic's Claude Cowork, while calling speed and scale its most obvious shift.